An editor-turned-developer at a news site has rewritten her agent's style procedures on a feature branch. She wants a trial run before merging, yet her test sessions keep using the old wording.

Which version loads depends on what is checked out. In Claude Managed Agents (beta), procedures under a mounted GitHub repository's root `.claude/skills` directory are repository skills, and they follow the repository's checked-out state. When the `github_repository` resource sets `checkout` (`Checkout` in C# and Go), skills come from that branch or commit. Otherwise they come from the repository's default branch, which explains the old wording if she left the field unset.

For the trial, she creates a new session in a cloud sandbox with `checkout` set to her feature branch. Setting it to a commit loads the skills as they stand at that commit.